**One line that must appear and one that must not, after a Compose tunnel change**

A healthy result after recreating the Docker Compose containers of a Claude Enterprise MCP tunnel has one message present and another absent. The wanted message is `relay authenticated`; the unwanted one is any `at capacity` line. If the first is missing or the second shows up, there is a tunnel client error to diagnose. Both messages are read from the tunnel client's log, shown by running `docker compose logs tunnel-client` in the install's deployment directory.